**Q: I'm embedding Zoom's hosted agent portal for cobrowsing in an iframe. What goes in the `allow` attribute?**

The Zoom Cobrowse SDK get-started guide, part of the Zoom plugin in the anthropics/knowledge-work-plugins repository, says the attribute must include five permissions: `autoplay *` for auto-playing media, `camera *` for camera access, `microphone *` for microphone access, `display-capture *` for screen capture, and `geolocation *` for location services. The agent portal is the Zoom-hosted page through which a support agent connects to a customer's cobrowse session. In the guide's example, the iframe starts with an empty `src` that is filled in once the agent's token has been fetched:

```html
<iframe 
  id="agent-iframe"
  width="1024" 
  height="768"
  src=""
  allow="autoplay *; camera *; microphone *; display-capture *; geolocation *;"
></iframe>
```